A partner on a law firm's ethics committee has heard colleagues claim that bar rules forbid generative AI, and he has to decide whether that rumor blocks a pilot of Claude.

Anthropic's June 2026 guidance on using Claude for legal work, which is Anthropic's perspective and not legal advice, describes a different picture. ABA Formal Op. 512 (2024) and later state and local bar opinions, including those from Florida, D.C., New York City, Pennsylvania, Texas, Oregon, and Alaska, apply lawyers' existing duties to generative AI rather than prohibiting it. Those duties are competence, confidentiality, supervision, and verification. Anthropic compares this to email and cloud storage: regulators first worried about client confidences passing through third-party servers, and the consensus that emerged allowed those tools with reasonable care in selecting and supervising the vendor. The partner can therefore frame his Claude review around meeting those four duties.